A grant-writing tool was built and tested on Claude Sonnet 5.6, and its developer wants to hand the short budget summaries to Claude Haiku 5.5. Both would return schema-shaped JSON. What should the response-handling code expect to change?

The feature is structured outputs on Claude Platform. Responses on Claude 5.5 and earlier models, including Claude Haiku 5.5, differ from later models in four ways:

1. **Stop reason:** these models don't return `schema_enforcement_failed`.
2. **Enum values:** capitalization can differ from the schema, so compare values case-insensitively.
3. **Optional properties:** Claude can skip one that the schema lists before a required one, even when the input has its value. List optional properties last, or require them and allow `null`.
4. **Streaming:** output arrives in smaller pieces.

The second and third differences produce no error, so the tool's schema and comparison code are where the developer handles them.